The stopping condition of the model × effort cost walk for a Claude app has two parts. First, no unprobed cell (an untested pairing of model tier and effort level) projects under c*, the cost of the incumbent cell that passed the eval's quality floor. Second, the extension trigger, which calls for probing the low-effort cell of the tier above the grid, is quiet. With both satisfied, the incumbent is the answer.